`thread={"type": "create"}` starts a Claude API message thread (beta) in the Python SDK, and `thread={"type": "continue", ...}` extends it. The second call repeats `model`, `cache_control` and `betas`, sends `max_tokens`, drops `system` and `tools`, and carries one new message plus the first response's `id`.

```python
client = anthropic.Anthropic()

first = client.beta.messages.create(
    model="claude-opus-5-6",
    max_tokens=1024,
    cache_control={"type": "ephemeral"},
    system="You help people plan hiking trips.",
    messages=[{"role": "user", "content": "Suggest a day hike."}],
    thread={"type": "create"},
    betas=["message-threads-2026-08-12"],
)

second = client.beta.messages.create(
    model="claude-opus-5-6",
    max_tokens=1024,
    cache_control={"type": "ephemeral"},
    messages=[{"role": "user", "content": "What should I pack?"}],
    thread={"type": "continue", "previous_message_id": first.id},
    betas=["message-threads-2026-08-12"],
)
```